During a weekend hackathon, Devon needs the smallest working screen that joins a Zoom video call and shows everyone's camera. The Zoom plugin's React Hooks reference has a quick-start pattern for `@zoom/videosdk-react` that does this.

The component calls `useSession` with a topic, token and user name, and gets the participant list from `useSessionUsers()`. It returns a short message early while `isLoading` or `isError` is true. Once `isInSession` is true, it gives each participant a `VideoPlayerComponent` inside one `VideoPlayerContainerComponent`:

```tsx
function VideoChat() {
  const { isInSession, isLoading, isError } = useSession(
    "session123", "your_jwt_token", "User Name"
  );
  const participants = useSessionUsers();

  if (isLoading) return <div>Joining session...</div>;
  if (isError) return <div>Error joining session</div>;

  return (
    <div>
      {isInSession && (
        <VideoPlayerContainerComponent>
          {participants.map(participant => (
            <VideoPlayerComponent key={participant.userId} user={participant} />
          ))}
        </VideoPlayerContainerComponent>
      )}
    </div>
  );
}
```

Devon imports those four names from `@zoom/videosdk-react` and swaps in his own topic and JWT.